MyBills AI is a plugin in the Claude marketplace that checks household bills in India without leaving the chat. It covers five kinds of bill: electricity, water, piped gas, mobile postpaid and broadband. The title on its marketplace listing is spelled "MyBiils AI", while the description beneath that title uses the spelling "MyBills AI". For a bill that it checks, the plugin reports the amount and the due date.